**Q: Experienced reviewer's worry: could credential redaction in a relayed Claude Code prompt hide what I'm actually approving?**

It can't hide the command, file path, or destination. Claude Code v2.1.234 or later replaces recognizable credential tokens with `[REDACTED]` in a channel permission request's `description` and `input_preview`, but it never masks a span that contains shell syntax, path characters, or URL characters. One rendering effect to expect is that masking covers key names inside `input_preview`, the JSON-shaped view of the tool's arguments, as well as their values. A key name your channel server displays may therefore differ from the key name in the real input.

Claude Code channels are in research preview, and Team and Enterprise organizations must explicitly enable them.